**Termination and resumption in an agentic `for` loop**

An unbounded `for` statement obliges its author to say how it ends. In a manual tool loop written with the Anthropic Go SDK for the Claude Messages API, the answer depends on `resp.StopReason`, the field that reports why a response stopped.

One value means that the turn is unfinished. `anthropic.StopReasonPauseTurn` reports that a server-side tool, one that the API executes itself, has reached its iteration limit. The program resumes by sending the history again, now including the paused assistant message and no additional user message. If any response has carried a container, that container's ID must accompany every later request.

Resumption could repeat without end, so Anthropic's sample loop bounds it:

```go
if resp.StopReason == anthropic.StopReasonPauseTurn {
    pauses++
    if pauses > 5 {
        log.Fatal("turn still paused after 5 resumes")
    }
    continue
}
pauses = 0

if resp.StopReason != anthropic.StopReasonToolUse {
    break
}
```

The reset to zero after each unpaused response means that only consecutive pauses count. Three pauses, a `tool_use` response and three further pauses never trigger the fatal call, while a sixth pause in a row does.

The final check is the first normal exit, taken when the stop reason is neither a pause nor `tool_use`. It precedes tool execution for safety: under any stop reason other than `tool_use`, a tool call in the response may have been cut off and must not be run.

The second normal exit is rare. A response can stop with `tool_use` while holding no tool call, which leaves the slice of result blocks empty. The loop tests `len(toolResults) == 0` and breaks there, so an empty user message is never sent.